A chess-coaching site explains players' blunders with Claude. Its developer plans to try a less expensive model and intends to read the scores first, then decide whether any dip feels tolerable.

He has the order backwards. An eval-driven cost-reduction search protects quality through the quality-band gate, one of three adoption gates alongside cost margin and mechanism. The gate has two requirements. It is judged on the held-out score, meaning cases that were not used to pick winners. And the candidate must land within a named band of the incumbent, the configuration currently serving players, with that band stated before the run.

In practice he writes down the allowed distance from the incumbent's score, runs the cheaper model, and compares. A result outside the band is a rejection however much it saves, and the band is not redrawn afterward.